A team building a customer support bot for a furniture retailer routes traffic among several Claude models. When one refuses a request, they resend it to another, and they want to know which models work with the discount on re-caching the conversation.

That discount is fallback credit, a Claude Platform beta enabled with the header `fallback-credit-2026-07-01`. It bills the tokens that a refused request read from its cache at the fallback model's cache read price on the retry. Its supported models are these ten:

- Fable: `claude-fable-5-2`, `claude-fable-5-1` and `claude-fable-5`
- Mythos: `claude-mythos-5-2` and `claude-mythos-5-1`
- Opus: `claude-opus-5-6`, `claude-opus-5-5` and `claude-opus-5`
- Sonnet: `claude-sonnet-5-6` and `claude-sonnet-5-5`

The team can compare their routing table with this list, then send the beta header on each request to those models that might be refused.